While writing tests for a Go recipe-planning service, Marcus builds a fake server that should receive the request made when a saved Bedrock agent note is edited. He registers a PATCH route out of habit, and his test never reaches it.

His code uses the Anthropic Go SDK's beta method `client.Beta.Bedrock.MemoryStores.Memories.Update`, which updates a memory, meaning one entry in a Bedrock memory store. This method uses POST: the request is `POST /v1/memory_stores/{memory_store_id}/memories/{memory_id}`. Marcus's fake route has to match that verb and path.

```go
// params is an anthropic.BetaBedrockMemoryStoreMemoryUpdateParams
memory, err := client.Beta.Bedrock.MemoryStores.Memories.Update(ctx, memoryID, params)
```

The arguments are a context, the memory's ID as a string, and the update params. The method returns `(*anthropic.BetaManagedAgentsMemory, error)`, the same memory type that `Memories.New` and `Memories.Get` return.